Organization settings > Connectors is where an Owner or Primary Owner begins adding a custom connector on Claude's Team and Enterprise plans. From there, the owner clicks "Add," hovers over "Custom," and selects "Web." Next comes the URL of the remote MCP (Model Context Protocol) server, entered exactly as the provider documents it, including any path, for example `https://example.com/mcp`. After clicking "Continue," the owner checks the name Claude filled in, since users see that name in the connectors list.